**Q: For my Claude Managed Agents agent, I was going to write "refactor the billing module" into the system prompt. Is that where tasks belong?**

That instruction belongs in a user message. In Claude Managed Agents (beta), the agent's `system` field holds the system prompt, whose job is to define the agent's behavior and persona. User messages are a separate thing, and they should describe the work to be done. In Python, a fitting value looks like this:

```python
agent = client.beta.agents.create(
    name="Coding Assistant",
    model="claude-opus-5-6",
    system="You are a helpful coding agent.",
)
```

An agent is a reusable configuration referenced by many sessions, so `system` says who the agent is, while "refactor the billing module" arrives as a user message in the session that does the job.